Overlapping time ranges in a trace are not a sign of bad data when a Claude Managed Agents session has async tools. A call and a model request can occupy the same moment, so adding up their durations may count some time twice. The item that overlaps is the OpenTelemetry span of a call that the API runs, which is a child of the turn span in which that call runs. Managed Agents is a beta feature, used with the header `managed-agents-2026-04-01`.